**We undid the swap on a Windows PC, and now the user wants that Claude for M365 data back in the add-in. Is there a way?**

Yes, if the folders you moved out include a `.leveldb` folder. Use that folder, plus any moved `.blob` folder, as the earlier store. Then repeat the whole restore procedure: back up and list the stores, find the folder Office uses now, and swap the store in. Don't skip steps, because Office can change its folder after an update.

The exception is a moved folder named exactly `https_pivot.claude.ai_0`. It holds a store in the newer format, which the restore steps can't restore. Don't copy that folder in.